Making the tools at `https://learn.microsoft.com/api/mcp` available in a Claude API chat from C# takes three steps: create a client for the endpoint over an HTTP transport, list its tools into the chat options, and send the prompt with those options. The chat side is an `AnthropicClient` from the Anthropic C# SDK exposed as an `IChatClient`:

```csharp
AnthropicClient client = new();
IChatClient chatClient = client.AsIChatClient("claude-opus-5-6").AsBuilder().UseFunctionInvocation().Build();

McpClient learningServer = await McpClient.CreateAsync(
    new HttpClientTransport(new() { Endpoint = new("https://learn.microsoft.com/api/mcp") }));
ChatOptions options = new() { Tools = [.. await learningServer.ListToolsAsync()] };
var response = await chatClient.GetResponseAsync("Tell me about IChatClient", options);
```

The code needs `using Anthropic;`, `using Microsoft.Extensions.AI;` and `using ModelContextProtocol.Client;`. `McpClient` belongs to the MCP C# SDK, the `ModelContextProtocol` library.